**A fresh key didn't fix the catalog page**

A cosmetics retailer's intranet has a page that shows staff which Claude plugins and connectors exist, read through the Admin API. One morning it comes up empty. The developer suspects the credential, creates a replacement key with the same scope, `read:compliance_org_data`, and sees no change.

The cause lies in an organization setting. Someone turned off the Compliance API the day before, and that switch reaches into the Admin API: while the Compliance API is off, keys can't use `read:compliance_org_data` to read plugins, connectors, and connector requests. Once it is on again, keys can read them again.

The fix is to have the **Compliance API** toggle switched back on, and soon, because Activity Feed events and Claude Enterprise local session transcripts that go uncaptured in the meantime are unrecoverable. The spare key can be deleted.